**I believe the Porkbun plugin for Claude has separate tools for reading DNS, DNSSEC and glue records, not one combined call. True?**

That is right. The Porkbun MCP server, the official Porkbun plugin in the Claude marketplace, lists `list_dns_records`, `list_dnssec_records` and `list_glue_records` as three distinct tools. Its other tools for reading a domain's configuration follow the same pattern of one subject per tool. Nameservers are covered by `get_nameservers` and URL forwarding by `list_url_forwards`. Transfers have two tools, `list_transfers` and `get_transfer_status`. The SSL bundle comes from `get_ssl_bundle`, and domain contacts come from `get_contacts`. That makes nine tools in this group, each exposed to AI agents from the Porkbun v3 API.